Someone in a group chat posts an AWS role identifier with the note "use this one for Anthropic." The developer of a farmers-market vendor directory, in the middle of writing permissions for the company's encryption key, has the paste shortcut ready.

That value shouldn't go in. When setting up customer-managed encryption keys (CMEK) with AWS KMS, the key policy names the IAM role that Anthropic uses to reach the key, and the only ARN to trust is the one Anthropic publishes in its documentation. An ARN that arrives by email or chat is never to be used. The published role is:

```json
"Principal": {
  "AWS": "arn:aws:iam::915198916910:role/anthropic-cmek-client-us"
}
```

This principal appears in two statements of the policy: the one allowing `kms:Encrypt` and `kms:Decrypt`, and the one allowing `kms:DescribeKey`.